**Reading older messages while the agent keeps producing output**

*If I go back to reread something in the `ant beta:sessions connect` terminal view, will new activity yank me down to the bottom again?*

It won't. Page Up and Page Down scroll through the transcript of the Claude Managed Agents session, and scrolling up pauses live following, so you can read an earlier message or tool call while the agent continues. When you've finished reading, press End to resume following the session. If the view ever seems to have stopped advancing after you paged back, End is the key to try. These keys apply to the terminal view of the command, which needs `ant` CLI version 1.32.0 or later.